The label `cma-server`, sent by a self-hosted Claude Managed Agents server as `metadata.user_id`, lives in the request body rather than in a header. On calls that reach Anthropic, it lets Anthropic count usage of self-hosted Managed Agents even after a proxy has removed the `User-Agent` header, which names the server software and version. When a model gateway or proxy passes a call on to another provider, `metadata.user_id` can travel along with it.